**What details does an attestation carry in the Compliance API's security posture results? I want to know who, when and why.**

An attestation from `GET /v1/compliance/organizations/{organization_id}/security_posture` gives the time in `attested_at`, a date-time.

The `comment` holds at most 2,000 characters. It is the text of the last save, which can keep words that an earlier administrator wrote. It is null when there is none or when the response's `comments_status` is not `available`.

The person is in `attested_by`, whose `type` is always `user_actor` and whose `user_id` is prefixed `user_`. That object is null when `comments_status` is `not_permitted`, when showing who attested is not enabled for the organization, when the person's account has been deleted, or while Anthropic holds back who attested for every organization.